The `legal_hold` block is the part of a matter's row in `_log.yaml` that the legal-hold skill, in Anthropic's litigation-legal plugin (claude-for-legal repository), fills when it first issues a hold. On that first issuance `last_refresh` equals `issued_date`, `next_refresh` defaults to six months after `issued_date`, and `released` is left null.

```yaml
legal_hold:
  issued: true
  issued_date: [YYYY-MM-DD]
  scope: "[one-line summary]"
  custodians: [list]
  last_refresh: [YYYY-MM-DD]   # same as issued_date on first issuance
  next_refresh: [YYYY-MM-DD]   # default: issued_date + 6 months
  released: null
```